**Q: I like to review a connector's tool list before adding it. Which tools does WeInc expose to Claude?**

The WeInc connector, which makes and publishes websites from a Claude chat, provides 18 tools. Its Claude marketplace listing names them in this order:

1. `add_item`
2. `browse_styles`
3. `check_domain`
4. `contact_button`
5. `create_website`
6. `edit_website`
7. `import_page`
8. `add_booking`
9. `connect_domain`
10. `my_websites`
11. `publish_website`
12. `read_website`
13. `request_change`
14. `search_check`
15. `site_qr`
16. `start_website`
17. `website_details`
18. `website_enquiries`

Note that `create_website` and `start_website` are two separate tools in the WeInc list, as are `edit_website` and `request_change`, and `check_domain` and `connect_domain`.